**"Add an introductory line"**

Under this item, Messages API code moving to Claude Opus 5.6 introduces certain system messages with a line of text. It applies when the message is sent after tool results and its content is a decision or a handoff note. The migration checklist lists it for every starting model: the seven Opus versions from Claude Opus 4.1 to Claude Opus 5.5, plus Claude Sonnet 5, Claude Sonnet 5.5 and Claude Sonnet 5.6.